**Q: Surely the analyzer in a Claude app's eval loop is supposed to read the lowest-scoring transcripts first, every time?**

No fixed order is required. The analyzer, the subagent that proposes each round's change during hill-climbing, first scans the train-split scores to pick transcripts, then reads however it likes. Sorting by the round's target metric is one option. It can also diff low scorers against high scorers, correlate across metrics, or look for cases that have stayed flat across rounds. The freedom covers method only: it still reads nothing outside the train split, and it still returns a proposed change with a short rationale citing the specific traces behind it.